Removal without a refund is a possible consequence of misconduct at Code with Claude 2026, and Anthropic keeps the right to apply it to any attendee who breaks the conduct rules or the Conference Terms & Conditions. Organizers choose whatever response they consider appropriate, which can extend to a formal warning, removal, or involving local law enforcement. A person told to stop harassment or another violation has to comply at once. These enforcement terms belong to the Code with Claude Code of Conduct.